A language-tutoring app shows the tutor's reply word by word and saves whatever is on screen to the student's lesson notes. Now and then a saved note stops mid-sentence, even though the session finished normally.

The app runs on Claude Managed Agents (beta) and draws its live text from event deltas: `event_delta` events that carry fragments of a reply while the model is still generating. These previews are best effort. When the server is under load, it might shed deltas for an event. The client then holds a contiguous prefix of the text, and no more deltas come for that event.

The fix is to save from a different event. The buffered `agent.message`, emitted after the model request completes, still arrives complete. Use the deltas for display only, replace the preview when `agent.message` arrives, and write the lesson note from that event's content.